Serving a customer whose account has no credit able to pay takes a deliberate second attempt. The first request, billed to the customer, is refused by the Claude API, and the developer's organization isn't charged in the customer's place. To get the work done, the developer resends it as a request the developer pays for, with `bill_to` set to `self` in `billing_policy` or with `billing_policy` omitted. Organizations that Anthropic has limited to billing customers can't do this. Refusal without automatic fallback is how Linked billing (beta) works.